A developer at a property management company fixed a bug in the in-house extension that staff run in Claude Desktop. She expects to remove the old one and have everybody reinstall.

A previously installed custom extension can be updated without removing and reinstalling it. The extension is an MCP Bundle (.mcpb file), and the update depends on its manifest.json. She increments the `version` field from the currently uploaded version and leaves the `name` value unchanged, because a changed name creates a new custom desktop extension instead of a new version. An Owner or Primary Owner of the company's Team or Enterprise plan then opens the custom upload pane under Organization settings > Connectors > Desktop, selects "Upload new version" from the kebab menu, and uploads the new file.